**Q: My calls to the Zoom API were working fine this morning and now they all come back 401. What is Zoom telling me, and what should I do about it?**

A 401 Unauthorized response means the access token, the credential sent in the `Authorization: Bearer {access_token}` header, is expired or invalid. That is how the OAuth token lifecycle guide in the partner-built Zoom plugin (Anthropic's knowledge-work-plugins repository) defines it. Zoom access tokens last 1 hour, so expiry is one candidate. The guide's fix depends on what your app holds: refresh the token if a refresh token is available, and otherwise re-authorize. Availability varies by flow. User OAuth and Device Flow issue refresh tokens, while S2S OAuth and Chatbot do not.